**Q: I've run paid search for years. What can Markifact's Google Ads plugin for Claude actually build and change, and will it push edits without asking me?**

Markifact's listing for Google Ads by Markifact, a plugin in the Claude marketplace, describes what Markifact's Google Ads MCP does. It builds Search campaigns, Performance Max campaigns and responsive search ads. It manages budgets, bids, keywords and negatives, and it runs reports and audits. On your second question, Markifact's answer is no. The listing states, "Every change waits for your approval." By Markifact's account, a bid change or a new negative keyword is held until you approve it.